Between answering and staying silent in a Slack channel with a guest, Claude Tag has a middle option: it answers, using only the Bundles attached to that channel itself. The Claude Tag API, a beta for Claude Enterprise organizations, expresses this as `guest_policy` set to `{"type": "channel_only"}` (**Channel only** in claude.ai), and it rejects the value with `400` for an organization that lacks the option. Answering corresponds to `{"type": "allow"}` (**Full access**), and not answering corresponds to `{"type": "restrict"}` (**Restrict**).